Project Operating Expenses is the third step of Discounted Cash Flow (DCF) analysis in the initiating-coverage skill's valuation reference in Anthropic's financial-services repository. COGS (cost of goods sold) is modeled as a % of revenue, drawing on historical margins. SG&A, often semi-fixed, is modeled as a % of revenue with scale effects. R&D, critical for tech and pharma, is also a % of revenue, while D&A follows the CapEx assumptions. The step ends with EBIT:

```
EBIT = Revenue - COGS - Operating Expenses
```